**Reading part of a file, or from a line to the end**

Sometimes only a section of a file matters, such as everything from line 24 onward. Claude expresses that with two integers, a start and an end, where counting begins at 1 and -1 in the second position stands for the end of the file. Directory listings do not use the pair, because it applies to files only. In the Claude Messages API, this optional array is the `view_range` parameter on the `view` command of the text editor tool, `str_replace_based_edit_tool`.

```json
{"command": "view", "path": "primes.py", "view_range": [24, -1]}
```